**Tracing one work item through a Python deployment of Claude Managed Agents**

Follow a single session through a self-hosted, sandbox-per-session setup in Claude Managed Agents (beta). The agent needs custom tools, so the image can't keep `ant beta:worker run` as its entrypoint. Custom tools and non-default memory sync settings both call for an SDK entrypoint that constructs `EnvironmentWorker` and calls `handle_item()` (`handleItem()` in TypeScript, `HandleItem()` in Go).

**Stage 1: launch.** The Python SDK poller on the host yields `work`, a `BetaSelfHostedWork` from `anthropic.types.beta.environments`. The launcher derives three values from it, including the secret that Anthropic issued for the session:

```python
env = os.environ | {
    "ANTHROPIC_WORK_ID": work.id,
    "ANTHROPIC_SESSION_ID": work.data.id,
    "ANTHROPIC_WORK_SECRET": work.secret or "",
}
```

Only those three, `ANTHROPIC_ENVIRONMENT_ID`, and `ANTHROPIC_BASE_URL` (if the host has it set) are forwarded into the container. The environment key and the API key are never forwarded.

**Stage 2: run.** The entrypoint starts with a client that has no credential:

```python
async with AsyncAnthropic() as client:
    worker = EnvironmentWorker(client, workdir="/workspace")
    task = asyncio.create_task(worker.handle_item())
    loop = asyncio.get_running_loop()
    for signum in (signal.SIGINT, signal.SIGTERM):
        loop.add_signal_handler(signum, task.cancel)
    with contextlib.suppress(asyncio.CancelledError):
        await task
```

`EnvironmentWorker` comes from `anthropic.lib.environments`. Because `handle_item()` has no arguments, it reads the forwarded `ANTHROPIC_*` variables, the same ones a spawn script passes, and uses `ANTHROPIC_WORK_SECRET` to authenticate.

**Stage 3: stop.** If the container is stopped, the handler for `SIGINT` or `SIGTERM` cancels the task. The worker then uploads any modified memory files and removes the memory store directories before it exits, and `contextlib.suppress` absorbs the `asyncio.CancelledError`.